**`stop_reason` on a resumed Claude stream (Python)**

`stream.get_final_message().stop_reason` reports why Claude stopped writing, and it needs checking on a resumed Messages API stream as well as on the original one. A resumed stream can also fail to finish. Only `"end_turn"` means the reply is done, so the Python code raises an error for every other value. Here `...` stands for the resume request's `model`, `max_tokens` and `messages` arguments. Resuming from saved text works for text only, on Claude 4.6 and later models.

```python
with client.messages.stream(...) as stream:
    rest = ""
    for text in stream.text_stream:
        rest += text
    end = stream.get_final_message().stop_reason
    if end != "end_turn":
        raise RuntimeError(f"incomplete: {end}")
```